**Scope grows mid-task: updating the allowance from a Go or Java client**

Halfway through a security audit, the user asks a Claude agent to cover a second repository. The loop's token allowance can be revised on the very next Messages API request. A Go or C# client sets a new `TaskBudget` in the top-level `OutputConfig`, and a Java or PHP client sets a new `taskBudget` in `outputConfig`. These are the SDK spellings of `task_budget` and `output_config` from the task budgets beta (`task-budgets-2026-03-13`). The trade-off is that earlier prompt cache entries no longer match.